**`SKILL.md` size recommendation (Agent Skills)**

`SKILL.md` is the instruction file whose full body loads into the agent's context window once a skill activates. The Agent Skills specification recommends keeping it under 500 lines and 5,000 tokens. Within that size it should hold just the core instructions that the agent needs on every run. When a skill legitimately needs more content, the detailed reference material moves out to separate files in `references/` or a similar directory.